The default model setting in a Claude Enterprise plan organization determines which Claude model new conversations start on. An organization can use one default for everyone, or it can set different defaults for specific custom roles. The controls are in Organization settings > Models. Three kinds of people can manage them: Primary Owners, Owners, and members whose custom role grants the Identity & Access permission.